Teams, memberships, and attachments in a Qonto business account each have tools that Claude can use once the account is connected. `create_team` concerns teams, `create_membership` and `get_authenticated_membership` concern memberships, and `get_attachment` concerns attachments. The four tools come from Qonto MCP, the connection offered by the Qonto plugin listed in the Claude marketplace.